Opening a streamed Claude response in Go returns a single value, the stream, with no `err` alongside it. Errors are picked up later: the program iterates with `for stream.Next()`, takes each event from `stream.Current()`, and afterwards tests `stream.Err()`. The Anthropic Go SDK method that opens such a stream is `client.Messages.NewStreaming`.

```go
stream := client.Messages.NewStreaming(ctx, anthropic.MessageNewParams{
	Model:     anthropic.ModelClaudeOpus5_6,
	MaxTokens: 1024,
	Messages: []anthropic.MessageParam{
		anthropic.NewUserMessage(anthropic.NewTextBlock("Describe a lighthouse.")),
	},
})

count := 0
for stream.Next() {
	_ = stream.Current()
	count++
}
if err := stream.Err(); err != nil {
	panic(err)
}
```